**Dashboard specification: usage by surface, identity kind and API key**

*Data feed.* The dashboard reads the Claude API's beta endpoint below, authenticated with an Admin API key or a key with the `read:analytics` scope. The endpoint returns a 400 error to organizations with HIPAA readiness enabled.

```
GET /v1/organizations/analytics/usage?starting_at=2026-03-01T00:00:00Z&group_by[]=product&group_by[]=actor_type&group_by[]=api_key_id
```

*Surface column.* Provide labels for `chat`, `claude_code`, `cowork`, `office_agent`, `claude_in_chrome`, `claude_design`, `chat_cowork_unified` and `claude_meetings`. Show `claude_tag` as Claude Tag (the Claude product in Slack), `science` as Claude Science, and `cc_security_autopatch` as work Claude Security runs for the organization. Accept null, which can occur when no known surface applies, and "other", which some unattributed usage carries.

*Tooltips.*
- `chat_cowork_unified`: Chat and Cowork unified is Cowork's features inside claude.ai chat. For members who have it on, this value replaces `chat` and `cowork`. Offer it in the filter menu only where the feature is available, since it isn't accepted as a filter elsewhere.
- `science`: When the Claude Science plugin is used in chat and Cowork, the usage can be reported under `chat`, `cowork` or `chat_cowork_unified`.

*Identity kind column.* `group.actor_type` says what kind of identity the usage is attributed to: `user_actor`, `service_account_actor`, `federated_actor` or `api_actor`. If a later version also groups by `actor`, the value matches `actor.type` wherever `actor` is set.

*Key column.* `group.api_key_id` is the tagged ID of the API key that authenticated the requests, independent of the identity that `actor` resolves to. A row can therefore pair a key with a kind other than `api_actor`. Label null as "not authenticated by an API key".